A real estate agent has built up useful memories in another AI assistant: the neighbourhoods he covers, the tone he likes in property descriptions. He opens a chat with Claude and wonders what to type so that Claude will fetch them all for him.

No prompt does that. With Configure, the portable memory behind the Configure Memory plugin in the Claude marketplace, memories from other assistants come in when the user sets up an account on configure.dev, and they do not come in through Claude. The agent should therefore do the import during account setup on that site. Once the memories are in his Configure profile, Claude can show him the profile on request and can search it when his request depends on something saved there.